**Timeline: from POST to `paused` on a self-hosted Claude Managed Agents server**

A pause stops an agent's running sessions and blocks new work. It uses two tools in sequence: raw HTTP to set it, because neither the SDK nor the `ant` CLI can pause an agent, and the Python SDK to watch it complete.

**Before the request.** The terminal points at your server. You accept that the sandboxes of all the agent's sessions will end, idle ones too, and that unpausing won't bring back their files outside a `/workspace` volume.

**The request.** Send `POST` to `$ANTHROPIC_BASE_URL/v1/agents/{agent_id}/pause` with three headers:

| Header | Value |
|---|---|
| `x-api-key` | The server API key |
| `anthropic-version` | `2026-10-21` |
| `anthropic-beta` | `managed-agents-2026-04-01` |

**The response.** The server returns the agent with `status.type` equal to `pausing`. Under `status.paused_reason`, `type` is `manual`, `paused_by` identifies the actor, and `paused_at` holds the timestamp.

**The next half minute.** Run this Python check repeatedly until the printed status has the type `paused`, which usually takes no more than 30 seconds:

```python
client = Anthropic()

agent = client.beta.agents.retrieve("agent_local_011CYm1BLqPXpQRk5khsSXrs")
print(agent.to_dict().get("status"))

for session in client.beta.sessions.list(agent_id=agent.id, include_archived=True):
    print(session.id, session.environment_id, session.status)
```

The loop prints each session's ID, environment ID, and status, with archived sessions included. Only an administrator sees every session of the agent, so the list can be incomplete for anyone else.

**After `paused`.** That value covers only what the server has recorded about the agent's own sessions. Some work can continue, so check which containers or pods are still running.